The orchestration layer in Claude Managed Agents (beta) is the Anthropic-run component that executes the agent loop. It is one half of a split design. The other half is a container that Managed Agents provisions for each session, a session being one run that references a saved agent config. That container serves as the agent's workspace, and the agent's tools execute inside it. A single session therefore involves two locations: the loop on Anthropic's orchestration layer, and tool execution in the session's own container.